**First plugin here. What's the order of steps for checking it before I send it to the Claude plugin directory?**

There are three steps, and the first is optional.

1. If you have Claude Code, Anthropic's command-line coding tool, run `claude plugin validate` on your machine to catch syntax and schema errors before you push.
2. In the developer portal at claude.ai/directory/manage, select **Validate** in the plugin submission form. This runs every directory check against your repository.
3. Read the report, fix each finding that it marks **Blocking**, and then submit.

A **Blocking** finding prevents submission until you fix the problem and validate again. The portal is open only to people who can submit plugins, so if you can't submit, ask someone who can to handle the **Validate** step.